**Design note: a subagent activity table fed by Claude Code hooks**

*Goal.* Record one row per subagent run, using a PostToolUse hook on the Claude Code `Agent` tool, which spawns subagents and reports back in `tool_response`.

*Two row types.* The `status` field separates them. Foreground subagents yield `"completed"`. Background subagents yield `"async_launched"`, because the tool returns when the task leaves the foreground: at once for a background launch, or at the handover for a foreground task that Claude Code backgrounds partway through. Those rows store `agentId`, `description`, `prompt`, `outputFile`, and `resolvedModel`. Their usage columns stay empty, since the response has no usage fields.

*Model column.* The meaning of `resolvedModel` follows the row type. For a completed run it is the starting model, which may not equal `tool_input.model` when `availableModels` or another override applies. For a background row it is whichever model was active when the agent went to the background, including a swap made before then.

*Token column.* We name it `final_request_tokens`. `totalTokens` combines input, output, and cache tokens from the subagent's final API request, and `usage` splits the same request into `input_tokens`, `output_tokens`, `cache_creation_input_tokens`, and `cache_read_input_tokens`. Neither covers the whole run, so the table does not sum them. Token and cost rollups across subagents come from the token and cost counters, filtered to `query_source` `"subagent"`.

*Report column.* Reading `content` is not enough in auto mode, where Claude Code provides the `SubagentHandback` tool. From Claude Code v2.1.271, a subagent running with that tool delivers its report through it, leaving only a short hand-back note in `content`. A second hook, PreToolUse or PostToolUse, matches `SubagentHandback` and stores `tool_input.message` as the report.